**Reading a bucket's progress from its status**

A script that sets up customer-owned storage for Enterprise Frontier Safeguards (EFS), which is in beta, can track two milestones through the Admin API. Once Anthropic's activation checks all pass and the Amazon S3 bucket can be attached, the status is `available`. Once a workspace attach request succeeds, the status is `active`. There is a third milestone that the status doesn't report: the moment when the attach has taken effect. Neither the `active` value nor a fresh read of the workspace shows that moment.